# Acceptance test: prove AWS STS federation works before shipping application code

Purpose: confirm that an AWS workload can trade an STS identity token for a Claude API access token through Workload Identity Federation (WIF), using only the `aws` CLI and `curl`. Run the test from inside the workload, so that STS sees the workload's own IAM role.

**Inputs.** Export the four WIF identifiers: `ANTHROPIC_FEDERATION_RULE_ID` (`fdrl_...`), `ANTHROPIC_ORGANIZATION_ID` (a UUID), `ANTHROPIC_SERVICE_ACCOUNT_ID` (`svac_...`) and `ANTHROPIC_WORKSPACE_ID` (`wrkspc_...`). In an EKS pod these are container `env` entries in the Pod spec, and the workspace variable is mandatory if the rule spans multiple workspaces.

**Procedure.**

```bash
JWT=$(aws sts get-web-identity-token \
  --region us-east-1 \
  --audience "https://api.anthropic.com" \
  --signing-algorithm RS256 \
  --duration-seconds 300 \
  --query WebIdentityToken --output text)

curl -sS https://api.anthropic.com/v1/oauth/token \
  -H "content-type: application/json" \
  -d @- <<JSON
{
  "grant_type": "urn:ietf:params:oauth:grant-type:jwt-bearer",
  "assertion": "$JWT",
  "federation_rule_id": "$ANTHROPIC_FEDERATION_RULE_ID",
  "organization_id": "$ANTHROPIC_ORGANIZATION_ID",
  "service_account_id": "$ANTHROPIC_SERVICE_ACCOUNT_ID",
  "workspace_id": "$ANTHROPIC_WORKSPACE_ID"
}
JSON
```

The first command saves the AWS-signed token in `JWT`. The second posts it as the `assertion` of a JWT bearer grant to Anthropic's token endpoint.

**Pass criteria.**

1. The response has an `access_token` whose prefix is `sk-ant-oat01-`.
2. The response has an `expires_in` field. Read it as a number of seconds.

**Note on `--region`.** Leave the flag in place, because only regional STS endpoints serve `GetWebIdentityToken`. The application's own STS client is subject to the same limit. If that client later says the operation does not exist, pin it to a region such as `us-east-1` and verify that the AWS SDK version it uses includes this API.